# Timeline: from first scan to shipped fix with Claude Security

Claude Security is Anthropic's hosted service for scheduled codebase scanning. Anthropic's AI-native SDLC playbook of August 21, 2026 recommends the following sequence.

**Before any scan.** The security lead connects repositories and sorts them into projects by repo, service or team.

**First full scan.** The most critical repositories go first, even those that other tools or earlier models have covered. The result serves as the baseline, and teams should expect that it will likely flag code they had considered clean.

**Schedule begins.** Each project gets its own schedule. For actively developed services, weekly is a sensible default, and a large or mixed repository can be scoped to one directory or branch.

**Findings arrive.** Reviewers triage with the confidence rating attached to each finding. A dismissal includes a reason, which is recorded so that the next run does not present the same finding as new.

**The finding is routed.** For a bounded problem, someone opens the suggested patch in Claude Code on the Web, reviews it and submits it to the PR review gate like any other change. Approval is out of reach for the agent that proposed it. A problem wider than one patch, for example an architectural weakness or a pattern that recurs across services, is written up as `intent.md`, the planning document of Stage 1: Plan, and starts there.

**The fix reaches production.** The team adds an eval for that vulnerability class to the continuous eval suite, so the configuration that steers the agent is tested against the class from then on.

**Record keeping.** Findings are exported as CSV or Markdown, or delivered through webhooks, so that the existing tracker and audit systems remain the system of record, where auditors already expect them.